A backend engineer at a property management company has messages from Zoom arriving at her server and needs to decide, for each one, whether to book a meeting or simply reply.

The sample Team Chat bot in the Zoom plugin (Anthropic's knowledge-work-plugins repository) does this when it handles the `bot_notification` webhook event. It reads `toJid`, `cmd` and `accountId` from the payload, sends `cmd` to the LLM through `callClaude(cmd)`, and runs `parseIntent` on the reply:

```javascript
case 'bot_notification': {
  const { toJid, cmd, accountId } = payload;
  const llmResponse = await callClaude(cmd);
  const intent = parseIntent(llmResponse);

  if (intent.type === 'create_meeting') {
    await handleCreateMeeting(toJid, accountId, intent);
  } else {
    await sendTextMessage(toJid, accountId, llmResponse);
  }
}
```

Only `intent.type === 'create_meeting'` leads to `handleCreateMeeting`. Every other result sends the LLM's reply back unchanged with `sendTextMessage(toJid, accountId, llmResponse)`.